`default_config` on an MCP toolset in Claude Managed Agents (beta) supplies the permission policy for tools that have none of their own, and it should be `always_ask`. Tools the MCP server introduces later then wait for approval. Set individual policies in the toolset's `configs`: `auto` for tools that only read data, and `auto` for tools that change data unless you cannot undo their changes outside the sandbox, in which case use `always_ask`. Java and PHP spell the field `defaultConfig`; C# and Go use `DefaultConfig` and `Configs`.